**The two conditions that come before enrollment in Enterprise Frontier Safeguards on Google Cloud**

Enterprise Frontier Safeguards (EFS), in beta and labeled Preview by Google Cloud, stores retained prompts and responses in a Cloud Storage bucket owned by the platform, the company that serves Claude to its own end customers. Enrolling the project is the last part of the one-time setup, and two conditions precede it.

The first is active storage. After the platform saves its buckets and any keys through the data controls API, Anthropic checks each one, usually in about half an hour. The platform retrieves the settings until every bucket and key reports `active`. A failed check names its cause in the response, and the remedy is to fix that cause and save the settings again.

The second concerns Google's data retention and data sharing settings. Both must be off for Claude models in every linked project; if either is on, Anthropic can retain that project's requests outside the bucket. New projects start with both off and need no action. A platform that uses the Cyber Verification Program asks its Anthropic account team before changing either one.

One request turns both off for one model, and it is repeated for each project, model and endpoint where either is on. `HOST` and `LOCATION` come from the endpoint, such as `aiplatform.us.rep.googleapis.com` and `us`.

```bash
curl "https://HOST/v1beta1/projects/PROJECT_ID/locations/LOCATION/publishers/anthropic/models/MODEL:setPublisherModelConfig" \
  -H "Authorization: Bearer $(gcloud auth print-access-token)" \
  -H "content-type: application/json" \
  -d '{
    "publisherModelConfig": {
      "claudeFeatureConfig": {"advancedAiEnabled": false},
      "dataSharingEnabledProvider": "MODEL_PROVIDER_UNSPECIFIED"
    },
    "updateMask": "claudeFeatureConfig.advancedAiEnabled,dataSharingEnabledProvider"
  }'
```

The sequence is therefore: storage `active`, Google settings checked, project enrolled.